**Code review: profile creation inside a Linked billing click handler**

This pull request, written with the Anthropic Python SDK, adds Linked billing (Claude Platform OAuth, beta). The function runs each time a customer clicks the link button.

```python
import anthropic

client = anthropic.Anthropic()

def on_link_click():
    profile = client.user_profiles.create(
        name="Example Customer Inc.",
        external_user_details={"reference_id": "cust_2abc3def"},
    )
    return profile.id
```

**Comment 1: the call is right, but it runs too often.** A user profile is a record in our organization that stands for one customer. This request sends what it should: a name and `reference_id`, our own ID for the customer. However, `reference_id` doesn't deduplicate anything. Every create request makes a new profile, even when the `reference_id` repeats, so three clicks would leave three profiles. Create the profile once, save the returned `id` (a value such as `uprof_01HV9Z`) with the customer's record, and have the handler read it from there.

**Comment 2: existing customers.** We need one profile for each Claude organization that will link. If a customer already has a profile, skip creation and use it, unless it's archived, because an archived profile can't be linked.

**Comment 3: check our organization's status.** If Anthropic has limited our organization to billing customers, the create request must also send `"access_type": "passthrough"`. This code leaves it out, and in that case we couldn't bill the profile. For a profile that already exists, the fix is to update its `access_type` rather than create a replacement.